A bulk request to delete items from a Claude project can fail with more items requested than were individually written to the audit log. The Claude API's `GET /v1/compliance/activities` flags that shortfall with a dedicated activity. For files, its type is `claude_project_file_bulk_deletion_audit_truncated`, and for documents the matching type is `claude_project_document_bulk_deletion_audit_truncated`.